The first lawyer hired at a growing software company has nothing on paper about how it handles lawsuits, and she worries that setup assumes a policy she lacks. The in-house path of the `/cold-start-interview` skill, in the litigation-legal plugin of the GitHub repository anthropics/claude-for-legal, covers that case. When no risk-calibration document is shared, Pillar 1 (Risk calibration) has Claude walk six topics:

1. risk appetite
2. severity × likelihood
3. materiality thresholds
4. settlement authority
5. plain-English escalation
6. insurance profile

The estimated time for each runs from one minute to three to five minutes. The pillar ends with an offer: "If you didn't upload a risk-calibration memo, want me to write your risk calibration and authority ladder up as a standalone memo you can share and maintain?"